A product manager at a furniture retailer already has a working room-planner web app. He asks whether the company's Model Context Protocol (MCP) server can simply hand a chat application the planner's address and have it appear.

MCP Apps, as recorded in SEP-1865 (created 2025-11-21, Final), left external URLs out of its first, HTML-only version. The authors recognized them as one of the easiest content types for servers to adopt, since regular apps can be embedded. They deferred the type over three concerns: model visibility, the inability to screenshot the content, and the review process.

One route may remain: external URLs may effectively be supported with the SEP's `externalIframes` capability. The team can either deliver the planner's UI as an HTML `ui://` resource or look into that capability. Because the SEP omits post-finalization changes, the current specification determines what is required.